`.worktreeinclude` is a Claude Code file that lists gitignored files to copy into new git worktrees. It sits at the repository root, applies at project scope only, and is meant to be committed. Its patterns use `.gitignore` syntax, and a file is copied from the main repository only when it both matches a pattern and is gitignored.